Luis keeps a hand-maintained wiki page for every AI agent that his e-commerce team runs on Amazon Bedrock, and the pages go stale. He would like to generate them from the API, but first he needs to know what information comes back.

The Get Agent (Amazon Bedrock) endpoint of the Claude API beta, `GET /anthropic/v1/agents/{agent_id}`, returns a Managed Agents agent as JSON. Its example 200 response has these top-level fields:

- For naming and labeling: `id`, `name`, `description`, `metadata`, `resource_arn` and `type`, whose value is `"agent"`.
- For history: `created_at`, `created_by`, `updated_at`, `archived_at` and `version`.
- For configuration: `model`, `system`, `tools`, `skills`, `mcp_servers`, `multiagent` and `execution_identity`.

In that example, `archived_at`, `multiagent` and `resource_arn` are `null`, so Luis writes his page template to handle null values in those fields.